**No client-side relay between executor and advisor**

An application does not have to carry messages between a working Claude model and the stronger model advising it. One call to `/v1/messages` covers the executor's request for guidance, the advisor's answer and the work that follows. A second request is needed for the exchange only when the turn pauses mid-call and has to be resumed. This single-request behavior belongs to the advisor tool, in beta on the Claude API.